**Choosing a value for `output_config.effort`**

`output_config.effort` sets the depth of adaptive thinking in the Claude API, taking over the job that `budget_tokens` did under extended thinking. The old budget shouldn't be translated into an effort level. The starting point is the level recommended for the model being called. From there, a developer compares levels on their own evaluations and uses the results to pick the value that the request sends.